Ten minutes before a radio quiz show goes on air, its fact-checking tool is supposed to load a long question bank into the prompt cache by sending a request that asks for no output. The developer builds that request by copying the live request to Claude Opus 4.5, reasoning allowance included, and setting `max_tokens` to 0.

The plan combines two things that can't go together. The no-output request is cache pre-warming. The allowance is extended thinking, set on the Messages API with `thinking.type: "enabled"` and `budget_tokens`. A budget must be at least 1,024 tokens and less than `max_tokens`, so a request with `max_tokens` set to 0 can't have one. Cache pre-warming therefore doesn't work with extended thinking, and the tool's design can't count on it while the budget stays.

Extended thinking is also deprecated and unsupported on Claude 4.7 and later models.